Lena manages IT for a small architecture practice, and an employee forwards her a pasted error: `'bash' is not recognized as the name of a cmdlet`. The employee was trying to install Claude Code on a Windows PC by following steps a friend had used on a Linux machine, and asks what is broken.

The error identifies the mistake: the macOS/Linux installer, which pipes a script into `bash`, was run on Windows. Claude Code provides a different installer for Windows, so Lena tells the employee to run the PowerShell command:

```powershell
irm https://claude.ai/install.ps1 | iex
```

She adds one more step to her reply. Once the installer finishes, the employee should open a new terminal and run `claude --version`, which prints a version number when Claude Code is installed.